The ticket-triage skill in Anthropic's customer-support plugin defines its workflow as six numbered steps. Step 1 is to parse the issue, and step 2 is to categorize and prioritize it. Step 3 checks for duplicates and known issues, after which step 4 determines routing. In step 5 the triage output is generated, and step 6 closes the process by offering next steps to the user.